**Plintify: Italian construction documentation for Claude**

Plintify is a plugin for Claude, listed in the Claude marketplace on claude.com. Its listing, written in Italian, presents it as "Il mestiere della documentazione edile italiana per Claude", the craft of Italian construction documentation brought to Claude. The documents it produces carry the style and format of whoever issues them, which the listing expresses as "con la veste dei documenti di chi li emette".

The listing names the range of work that Plintify handles. It begins with the computo metrico, the bill of quantities, drawn from the papers of a project. It continues with the capitolato (the specifications), the documents known by the abbreviations POS and SAL, the verbale dei nuovi prezzi (the report on new prices), the cronoprogramma (the works schedule) and the closure of the construction site. It also includes PriMus computi in XPWE format.

Two kinds of component make up the plugin. One is a connector, itself named Plintify, which connects to app.plintify.com. The other is a set of skills, among them `capitolato`, `chiusura-cantiere`, `computo`, `cronoprogramma`, `dati-dello-studio` and `nuovi-prezzi`.

The `capitolato` skill shows how closely a skill follows a professional role and a legal text. It treats the capitolato speciale d'appalto, the special tender specifications, as a designer (progettista) writes it. That means the contract schema (schema di contratto) and the two-part capitolato of Allegato I.7, art. 32, of D.Lgs. 36/2023, with coverage of each item in the elenco prezzi, the price list.